A Claude API workload that relies on vision, defines tools or uses prompt caching can keep those features when it moves to asynchronous processing. All three are accepted in batched requests, along with most other Messages API features, though not every one. The Message Batches API (`POST /v1/messages/batches`) is what carries these features over to batch work.